The lead developer of a stargazing guide decides the app has been compromised. It calls Claude with no server in between, so there is nothing of hers to switch off, and she can't recall which workspace it bills.

The app uses App Attest through Claude for Foundation Models (beta Swift package, OS 27 betas), so the off switch is its app integration in the Claude Console:

1. Go to `platform.claude.com/keys/app-integrations`. The list covers every workspace in the organization, the **Workspace** column shows where each integration belongs, and the **Workspace** filter narrows the list.
2. At the end of the row, open **More actions** (three dots), select **Revoke** and confirm.

Outstanding tokens are revoked, and devices can't request new ones. Revocation is permanent and covers every bundle ID in the integration. To restore access, she creates a new integration and ships an update with its client ID in `.appAttest(clientID:)`.